Three lookups often come back together in a translation-glossary agent, and its developer has been attaching the running time to all three results. The opening request, which has no lookups yet, gets no time at all.

Anthropic's format for showing an agent elapsed time, measured with Claude Opus 5.5 on the Claude API, puts one stamp in the newest `user` message of every request, and its position depends on what that message holds. When the message carries tool results, the stamp goes at the end of the last tool result's text, after a blank line:

```text
Term found: "escrow" appears in 4 glossary entries.

[elapsed 252s]
```

The other two results from that turn stay unstamped. On the agent's first request, the stamp is its own text block, placed after the task. The value is the elapsed time in whole seconds.